**Exercise: correct these install notes for self-hosted Claude Managed Agents on Kubernetes**

Each note below contains an error about a secret or certificate in a Kubernetes install of self-hosted Claude Managed Agents. Find it before reading the correction.

**Note 1: "`secrets.env` stays on the admin machine for future use."**
The file is temporary. It is restricted with `chmod 600` and holds `PG_PASSWORD`, generated by `openssl rand -hex 32`, and `UPSTREAM_KEY`, the Claude API key that you type over the placeholder `sk-ant-...`. You delete it after creating the server's Secrets, and `cma-server-db` keeps the database password.

**Note 2: "The Secrets use the same variable names as the file."**
The names change after `source secrets.env`:

```bash
kubectl -n cma-server create secret generic cma-server-db --from-env-file=/dev/stdin <<EOF
PGPASSWORD=$PG_PASSWORD
EOF
kubectl -n cma-server create secret generic cma-server-upstream --from-env-file=/dev/stdin <<EOF
ANTHROPIC_API_KEY=$UPSTREAM_KEY
EOF
```

**Note 3: "The encryption key is in a Secret, so no other copy is needed."**
A restored database needs this key, which the server uses to encrypt the credentials that it stores. Print it with `echo "$ENCRYPTION_KEY"` and keep a copy outside the cluster. It is created like this:

```bash
ENCRYPTION_KEY=$(openssl rand -base64 32)
kubectl -n cma-server create secret generic cma-server-keys --from-env-file=/dev/stdin <<EOF
CMA_SERVER__API_KEY=$(openssl rand -hex 32)
CMA_STORE__CREDENTIALS_ENCRYPTION_KEY=$ENCRYPTION_KEY
EOF
```

**Note 4: "The dispatcher's certificate goes in `cma-server`, and we keep `tls.key`."**
The dispatcher, which assigns sandbox pods to sessions, serves a certificate that the sandboxes trust, and it belongs in the namespace `cma`. It is applied as the TLS Secret `cma-dispatcher-tls` and as the ConfigMap `cma-dispatcher-ca` (`--from-file=ca.crt=tls.crt`), after which the local `tls.key` is removed. It is made under `umask 077` by `openssl req -x509` with a P-384 EC key and `-days 825`, the subject `/CN=cma-dispatcher.cma.svc`, and the alternative names `DNS:cma-dispatcher.cma.svc` and `DNS:cma-dispatcher.cma.svc.cluster.local`.